Seven steps take a Zoom Team Chat bot from a user's action to its reply:

1. The user triggers a slash command, clicks a button or sends a message.
2. A webhook goes from Zoom to the Bot Endpoint URL.
3. The signature is verified by the server.
4. A 200 response is sent immediately.
5. The request is processed asynchronously.
6. External APIs are called, if needed.
7. A chatbot message is sent back to Zoom.

The Zoom plugin for Claude calls this sequence the chatbot lifecycle, and its samples reference reports it as shared across all the official samples it analyzed.